**Seven tests that validate an equity valuation**

Seven checks are to be run on every valuation, not only when a result looks odd. They test it against the company's historical multiple, its peers, the growth implied by the current price, the reasonableness of its market capitalization, the size of terminal value, the reasonableness of the weighted average cost of capital (WACC), and the implied returns. The instruction to Claude, "Always perform these validation checks", opens the sanity checks in Task 3 of initiating-coverage, a skill in the equity-research plugin of anthropics/financial-services.